Promptless, a documentation plugin on the Claude marketplace, gives Claude three abilities once it is connected, according to its listing. First, Claude can run a search that covers every page of the documentation. Second, it can read content and edit that content directly. Third, it can ship the changes. These capabilities depend on Promptless having been connected to Claude.